Keeping the Claude API key off the worker host is possible because the environment key authorizes posting custom tool results in Claude Managed Agents (beta). When Python code wraps an MCP (Model Context Protocol) server, the self-hosted worker reads `ANTHROPIC_ENVIRONMENT_KEY` and builds its client like this:

```python
environment_key = os.environ["ANTHROPIC_ENVIRONMENT_KEY"]
client = AsyncAnthropic(auth_token=environment_key)
```

Creating the agent with the wrapped tool declarations is a separate script for a separate machine, wherever you create agents. It calls plain `AsyncAnthropic()`, which relies on `ANTHROPIC_API_KEY`.